Viewing a screen share starts and stops in response to an event. An app on the Zoom Video SDK for Web begins the view with `await stream.startShareView(canvas, payload.userId)` once the payload's state equals `'Active'`, and otherwise ends it with `await stream.stopShareView()`. The media stream, `stream`, comes from the client after joining. The event delivering that payload is named `active-share-change`.

```javascript
client.on('active-share-change', async (payload) => {
  if (payload.state === 'Active') {
    await stream.startShareView(canvas, payload.userId);
  } else {
    await stream.stopShareView();
  }
});
```